# Questions about custom command files and skills in the Claude Agent SDK

**I wrote files in `.claude/commands/` before adopting the SDK. Must I convert them?**
No. Custom command files are flat Markdown files whose filenames become command names, and they keep working in Agent SDK sessions. Skills are the recommended successor, but nothing breaks if the files stay as they are.

**How does a command file compare with a skill?**
Take a deployment command. The file `.claude/commands/deploy.md` creates `/deploy`. A skill saved at `.claude/skills/deploy/SKILL.md` would work the same way. If a command file and a skill share a name, Claude Code's rules for resolving shared names decide which one runs.

**Which folders does the SDK read?**
Command files load from the two scopes that skills use. For skills, these two are the most common discovery levels.

| Scope | Skills | Command files |
|---|---|---|
| Project | `.claude/skills/` | `.claude/commands/` |
| Personal | `~/.claude/skills/` | `~/.claude/commands/` |

**Where should a new skill go?**
Decide by reach. A skill tied to one codebase goes in `.claude/skills/`, where only the current project can use it. A skill that you want everywhere goes in `~/.claude/skills/`, which makes it available across all your projects.

**How can I check that `/deploy` was found?**
Read the `slash_commands` field of the `system/init` message, the system message with subtype `init` that arrives near the start of the stream. The list mixes built-in commands, bundled skills, your user-invocable skills and `.claude/commands/` files. In TypeScript the value is `message.slash_commands`, and in Python it is `message.data["slash_commands"]`.